# Pre-mortem: three ways a long orchestration session could go wrong

A team plans to build a real workload on Anthropic's Python orchestration mode example for the Claude API, in which `claude-opus-5-6` fans substantive tasks out to parallel subagents through a Workflow tool. Before writing code, the team imagines that the launch has failed and works backward.

**Imagined failure 1: the quota is gone.** The model issued one Workflow call after another, and each respected `MAX_TOTAL_SUBTASKS`, the constant that limits how many subtasks a single call may queue. Nothing added the calls together. *Prevention:* budget enforcement. The harness counts every subagent launched during the session and refuses to go past a hard cap, so a runaway plan cannot drain the quota.

**Imagined failure 2: the journal could not be relied on.** Workers on several machines depended on the example's journal, which is a local JSON file. *Prevention:* durable journaling, meaning a replacement store that meets two conditions. It must survive process restarts, and it must stay safe when writers on different machines update it concurrently.

**Imagined failure 3: a command damaged the host.** The team had thought about a single agent with shell access. In fact the fan-out puts several agents to work at once, and all of them run model-written bash commands straight on the machine with no sandbox. *Prevention:* add sandboxing before using the code for anything beyond local experimentation.

**Not on the risk list.** None of these fixes calls for a redesign of the example's patterns. The mode reminders, the standing consent in the tool description, the practice of journaling and the verification wave (a second round of subagents that checks the first round's results) all move into production unchanged. The work goes into the execution substrate that surrounds them.